**Comparison: the stated limits of skills in Reddit Ads Optimizer – Automations.app**

The Claude marketplace on claude.com lists Reddit Ads Optimizer – Automations.app as a plugin that users can add to Claude. Its nine skills for Reddit Ads share one property in the listing: they are read-only. Three of the skills also carry a specific condition in their own descriptions, and the conditions differ in kind.

| Skill | What it does | Condition stated in the listing |
|---|---|---|
| `reddit-ads-budget-pacing` | Reviews Reddit Ads delivery and marginal efficiency | Works "without changing spend" |
| `reddit-ads-community-targeting` | Maps Reddit communities, interests and keywords to hypotheses | Works "without scraping or inferring personal traits" |
| `reddit-ads-action-plan` | Turns Reddit Ads evidence into a prioritized action plan | The plan is "human-reviewed" |

The pacing skill's condition concerns money. It examines how ads are being delivered and how efficient the marginal spend is, while spend stays as it was.

The targeting skill's condition concerns method. Its product is a set of hypotheses tied to communities, interests and keywords, and it arrives at them with no scraping and no inference about anyone's personal traits.

The action-plan skill's condition concerns oversight. It ranks actions on the basis of Reddit Ads evidence, and the resulting plan is one that a human reviews.

All three conditions sit alongside the read-only description that the listing applies to the plugin's full set of nine skills.